**Writing a switch statement on `product_surface` for Compliance API sessions. Which values go with which family?**

Local sessions, which run on users' machines, have IDs prefixed `clls_` and report `cowork`, `claude_code`, `claude_science`, `claude_in_chrome`, or a value starting with `office_agents` (for example `office_agents/excel`). Match that last group by prefix rather than equality.

Remote sessions have IDs prefixed `cse_` and report `cowork_remote`, `claude_tag`, or `claude_projects`. Cowork shows up in both families, under different values.

Treat IDs as opaque strings, because the format might change without notice. Neither ID prefixes nor `product_surface` values apply to OpenTelemetry logging. The session endpoints are for Claude Enterprise organizations; coverage is stable for Cowork, Claude Code, and Claude for Microsoft 365, and in beta for the other products.